A Claude Code user who wants skills powered by DuckDB can find them packaged as a single plugin in the Claude plugin marketplace on claude.com. The marketplace credits the DuckDB Foundation as the maker of that plugin, and its listing includes a "View source" link for the plugin's code. The plugin is named DuckDB Skills.